`CitationsSearchResultLocation`, spelled with the plural `Citations`, is the type returned when a `search_result` block is cited in the Claude API C# SDK. It exposes `CitedText` and `Source`. The cited block is sent as a `SearchResultBlockParam` with `Source`, `Title`, `Content` and `Citations`, in the same `List<ContentBlockParam>` as the message's other content.

```csharp
// Request: an entry in the List<ContentBlockParam>
new SearchResultBlockParam
{
    Source = "https://docs.example.com/api",
    Title = "API Reference",
    Content = [new() { Text = "Rate limit: 1000 requests per hour." }],
    Citations = new() { Enabled = true },
},

// Response: a case in the switch on citation.Value
case CitationsSearchResultLocation s:
    Console.WriteLine($"{s.CitedText} ({s.Source})");
    break;
```